**Replay protection for federated tokens**

To keep a token from an external OIDC identity provider from being used more than once in the Claude API's jwt-bearer exchange, an organization can have single-use enforced on the token's `jti` claim. The protection has a limit: an assertion that has no `jti` claim still gets accepted, and single-use is not enforced for it. The choice is made per federation issuer, which is the API's record of the trusted provider. The Update Federation Issuer endpoint exposes it as the optional boolean `check_jti`.